Entities, variants, references, completeness, channels, events and jobs each have at least one tool named after them in the Merchkit plugin for Claude. Entities have `create_entity`, `get_entity`, `list_entities` and `update_entity`. Jobs have `get_job` and `list_jobs`. The remaining subjects have one tool each among these: `list_variants`, `get_references`, `get_completeness`, `list_channels` and `list_events`. Merchkit's Claude marketplace listing gives all eleven names.